# Memo to the finance team: why one API call is not one unit of cost

Our application now uses server-side fallback on the Claude API, under the beta `server-side-fallback-2026-07-01`. This memo explains what that does to the usage figures that you reconcile each month.

**What the feature does.** A safety classifier can refuse a request. When that happens to a request that carries the `fallbacks` field, the API runs it again on another model without any retry code on our side. No other kind of failure starts this process. The feature is in beta on the Claude API and on Claude Models on Google Cloud (Anthropic managed).

**What our logs show.** Each run on a model is called an attempt. However many attempts take place, our server receives a single response, so one row in the request log can stand for work on more than one model.

**How it is priced.** Pricing is defined attempt by attempt, and the API reports the billing of those attempts in the response. The response is therefore the record that engineering will store for you, in place of an estimate built from the model named in the request.

Three details affect forecasts:

- Prompt caches belong to one model, so a fallback model doesn't read the first model's cache.
- Every attempt uses the `service_tier` of the original request.
- Token counting doesn't accept `fallbacks`. To size a prompt in advance, we count it separately with each model's ID.

Batch jobs stay outside all of this, because batch processing doesn't accept `fallbacks`.